A senior analyst at a subscription business keeps telling new hires which tables mislead and which team owns churn questions. Now an AI agent will answer those questions, and he needs to put that knowledge on paper.

The reference-doc template in Anthropic's article "How Anthropic enables self-service data analytics with Claude" has a place for each piece. Every governed table gets one short section under Key Tables:

```
### [table_name]
- **Grain**: [...] · **Scope/exclusions**: [...]
- **Usage**: [when to use it, when NOT to, join keys, required filters]
```

Grain is what one row represents. His warnings belong under Gotchas, which lists "the wrong-answer modes a senior analyst would warn you about." Questions that belong to another area go under Cross-References, which points to the neighboring domain docs that own adjacent questions.